**Can a tool change or `output_config` expire after one turn?**

Not through `clear_at`. In the Claude Messages API, only text can be scoped to a single turn. A request is rejected with a 400 error when a self-clearing system message also carries `output_config`, a `tool_addition` block or a `tool_removal` block. The fix is to split the work across two `role: "system"` messages: one without `clear_at` for the tool change or `output_config`, and one holding just a string or `text` blocks for the temporary note. That second one is the turn-scoped system message, set with `clear_at: "next_user_message"` and in beta behind `mid-conversation-system-clear-at-2026-08-21`.